**Commercial Terms of Service and Claude sign-in**

The Commercial Terms of Service are one example of the agreement with Anthropic under which signing in with Claude is provided. That agreement applies together with the Service Specific Terms. Signing in with Claude, including sign-up while adding a connector, is a Beta Service: prerelease software whose endpoints, parameters and behavior can change during the beta and which might not be suitable for production use.